**What actually passes between Claude Code and my server when someone attaches an MCP resource?**

A resource is data your MCP server offers at an address, or URI. When a person attaches one, Claude Code asks the MCP server for the resource at that address. The server runs the resource's function, which might fetch an agenda from a booking system, and replies with JSON holding three fields: `uri` for the address, `mimeType` for the format label, and `text` for the content. An agenda resource returns this:

```json
{
  "uri": "agenda://spring-workshop",
  "mimeType": "text/markdown",
  "text": "# Spring workshop, March 12\n\n- 9:00-10:00 Opening talk\n- 10:30-12:00 Design talk\n- 13:00-14:30 Planning talk\n"
}
```